**Q: My script hardcodes `build-report.mjs` for evals from the claude-api skill's build-eval workflow, and it fails when that file is missing. Isn't it always installed?**

No. The full viewer, `build-report.mjs`, is used only when it is on disk; otherwise you fall back to `build-report-lite.mjs`. Both belong in `shared/evals/report` under the skill's base directory, which is the path shown as "Base directory for this skill" when the skill loads. Test for the full builder first:

```bash
R="<base directory>/shared/evals/report"
B="$R/build-report.mjs"; [ -f "$B" ] || B="$R/build-report-lite.mjs"
node "$B" .claude/hillclimb/<flow>/
```

The argument is your flow's directory, `.claude/hillclimb/<flow>/`, which the report is generated from. Substitute the real base directory and your flow name before running it.